**Q: Can someone paste a complete example of an MCP "resource not found" response? I want to compare it with what my server emits.**

This is the pattern given in SEP-2164, the Model Context Protocol proposal created on 2026-01-28 that standardized this error:

```json
{
  "jsonrpc": "2.0",
  "id": 2,
  "error": {
    "code": -32602,
    "message": "Resource not found",
    "data": {
      "uri": "file:///nonexistent.txt"
    }
  }
}
```

Check the `code` first: it must be `-32602`, the JSON-RPC code for Invalid Params. Then look at `data`, which should hold the `uri` your server could not find; `file:///nonexistent.txt` is only the sample value. The example's message is "Resource not found". SEP-2164 is Final and shows the design as accepted, so the current MCP specification and its changelog take precedence over it.